The spend-cap error on Claude Platform on AWS is an HTTP 429 response. API requests return it once the organization's usage for the calendar month reaches the monthly spend cap of its usage tier, whether Start, Build, or Scale. Retrying doesn't succeed while the cap is in effect. Requests work again at 00:00 UTC on the first day of the next month, or earlier if the organization moves to a higher tier, which it can request.